**Q: The `grep` tool in Managed Agents takes a glob pattern like the `glob` tool does, yes?**

No. Both tools have a field called `pattern`, but for `grep` it holds a regular expression. In the `agent_toolset_20260401` toolset of Anthropic's beta Managed Agents API, `grep` searches file contents for that regular expression and returns the matching lines. The `glob` tool, by contrast, takes a doublestar glob pattern such as `**/*.go` and returns matching paths.

A `grep` input that looks for lines containing either of two words looks like this:

```json
{"pattern": "TODO|FIXME"}
```

The input type is `BetaManagedAgentsAgentToolset20260401GrepInput`, and `pattern` is its one field that is not optional.